A computer use agent that ran on Claude Opus 5 can start failing with 400 errors once its model becomes `claude-fable-5-2` or `claude-mythos-5-2`. The thing to check is the tool declaration. If it still names `computer_20251124`, which Claude Opus 5 took alongside a beta header, both Claude Fable 5.2 and Claude Mythos 5.2 will reject it, with Amazon Bedrock as the only platform exempt. Everywhere else, the agent loop has to be updated for the toolset and the request has to declare `computer_toolset_20260801`.